**Self-test: four problems on Claude Managed Agents event streams in Java**

Each problem concerns the Anthropic Java SDK, where a session's events are read from `client.beta().sessions().events().streamStreaming(session.id())`.

**Problem 1.** A program sends a `BetaManagedAgentsUserMessageEventParams` built with `.addTextContent("Fix the failing test")` and calls `streamStreaming` on the next line. What is wrong?

*Answer.* The order is reversed. Events from before the stream opened are not delivered on it, so `streamStreaming(session.id())` has to run first and the message second.

**Problem 2.** How is the text of an agent-message event extracted?

*Answer.* The event holds content blocks, and each block's `text()` may be empty, so the value is reached through `ifPresent`:

```java
event.asAgentMessage().content().forEach(block ->
    block.text().ifPresent(textBlock -> System.out.print(textBlock.text())));
```

**Problem 3.** `event.isSessionError()` returns true halfway through a task. Should the loop end?

*Answer.* It should not. Work can stay open after an error, so the branch reports the problem, for example with `System.out.println("\n[Error]")`, and the loop reads the next event.

**Problem 4.** Which of these events end the loop: (a) session terminated, (b) session idle with stop reason `requires_action`, (c) session idle with another stop reason, (d) session error?

*Answer.* Only (a) and (c). Case (a) is `event.isSessionStatusTerminated()`. Case (c) is `event.isSessionStatusIdle()` with `event.asSessionStatusIdle().stopReason().isRequiresAction()` returning false. In cases (b) and (d) the client keeps streaming.